**The k12-teacher-skills security policy on priorities and researchers**

The security policy of anthropics/k12-teacher-skills, Anthropic's GitHub repository of agent skills included with Claude for Teachers, makes two statements about Anthropic's position. First, it says, "The security of our systems and user data is Anthropic’s top priority." Second, it says that Anthropic appreciates the work of security researchers who act in good faith in identifying and reporting potential vulnerabilities. Both statements are Anthropic's own and appear in the file SECURITY.md.